Comparing test runs over several months is easier when the underlying model has not changed between them. The Claude API guarantees that constancy for the lifetime of a model ID, but the convenience aliases it accepts for some earlier models fall outside the guarantee. A team running such comparisons on a Claude 4.5 model should skip the short alias, such as `claude-haiku-4-5`, and send the ID that includes the snapshot date: `claude-haiku-4-5-20251001`.